`email-template-blocks` is a skill included in Email Template Design – Automations.app, a Claude marketplace plugin for building HTML email templates. Its listed function is to design portable HTML email template blocks and reusable modules. The listing names six things that these blocks and modules are for: headers, heroes, buttons, feature rows, dividers and footer variants.